Code from a GitHub repository can be made part of a Claude project's knowledge, where Claude can access and process it. You locate the repository either by searching those you have access to or by pasting its URL, then mark the files and folders you want in a file browser. To start, find the "+" button at the upper right of the project knowledge section; the drop-down entry is labeled "GitHub". Prior authentication with GitHub is required.